Reading Word and PDF files is a capability that a developer can add to Claude Code by authoring a Model Context Protocol (MCP) server. With the server in place, a user can ask, "Convert the tests/fixtures/mcp_docs.docx file to markdown" without naming any tool, and get the markdown version of the document back. Behind that result, the MCP client inside Claude Code calls the developer's own tool on the server, which in this example is named `document_path_to_markdown`.